# The shape of a Claude API webhook payload (beta)

Webhooks in the Claude API are a beta feature, and every payload they carry has the same outer structure: a `BetaWebhookEvent` object. This outer object, often called the envelope, has four fields.

| Field | Contents |
|---|---|
| `type` | The object type, which is always the string `"event"` |
| `id` | A unique identifier for the event, intended for idempotency |
| `created_at` | An RFC 3339 timestamp string (format `date-time`) for when the event occurred |
| `data` | A `BetaWebhookEventData` object describing the event |

Because the envelope's `type` never varies, it cannot tell a receiver what happened. The event name, for instance `session.created` or `agent.updated`, sits one level down in `data.type`.

```json
{
  "type": "event",
  "id": "<event id>",
  "created_at": "2025-01-15T09:30:00Z",
  "data": {
    "type": "agent.archived",
    "agent_id": "<agent id>",
    "organization_id": "<organization id>",
    "workspace_id": "<workspace id>",
    "id": "<agent id>"
  }
}
```

Two fields in this payload are called `id`, and they mean different things. The outer one identifies the event itself. The one inside `data` is deprecated and identifies the resource named by the prefix of `data.type`, which is the agent in this example.

`BetaWebhookEventData` is one of many concrete object types, each named on the pattern `BetaWebhook<Resource><Event>EventData`. The `data` shown above is a `BetaWebhookAgentArchivedEventData`, whose `type` is `"agent.archived"`. By the same rule, `BetaWebhookDeploymentRunFailedEventData` has the `type` `"deployment_run.failed"`, and `BetaWebhookSessionRequiresActionEventData` has `"session.requires_action"`.